Lower cost and more resources are the two goals illustrated for deploying the Claude Code Agent demo with `cdk deploy`. The larger, production setup passes `-c environment=prod -c cpu=4096 -c memory=16384`. The cheaper setup passes `-c useFargateSpot=true -c cpu=1024 -c memory=4096 -c logRetentionDays=3`, which means 1 vCPU, 4096 MB of memory, three days of logs and Fargate Spot instances. The claim that Spot is 60% cheaper, like both examples, comes from the infrastructure README of anthropics/riv2025-long-horizon-coding-agent-demo, which is archived.